"Allow attribution to individual users" is the organization setting in Claude Enterprise that determines whether the attributed view appears in smart reports, including for delegates who report on assigned groups, departments, or cost centers. The attributed view shows user emails and session IDs, and it appears only when the setting is on. Reports run by delegates fall under the same privacy guardrails as other smart reports.